**Old tool calls fire again while I replay history**

*My Python worker for Claude Managed Agents (beta) acts on each past event as it loads, and finished tools rerun.*

Replay everything before acting. A call's result comes later in the history than the call, so acting per event sees it as open. Anthropic's reference loop (Python 3.11+, `anthropic` 2.19.0+) is ordered like this, shortened:

```python
async with await sessions.events.stream(session.id) as stream:
    async for event in sessions.events.list(session.id):
        track(event)
    update_tasks(group)
    async for event in stream:
        track(event)
        update_tasks(group)
```

`track` records each call's state, and `update_tasks` starts or cancels prompts and tool runs. One update after the full replay means that closed calls are neither prompted nor run. The stream opens before the listing, so no event falls between the two.